**Claude's deck is good overall, but the pricing slide is a wall of text. I thought I'd have to ask for the entire presentation again to fix it. True?**

Not at all. Send a follow-up prompt in the same conversation that targets that one slide and spells out the changes. For example:

```
The pricing slide is too dense. Split the implementation fee and the annual subscription into separate line items, and move the support details into a smaller note at the bottom. Keep the layout consistent with the rest of the deck.
```

The final sentence asks Claude to keep the reworked slide in line with the others. Pricing is where a client's executives slow down, so that slide deserves its own pass.